**Design note: planning Claude Tag access for a team's channels**

Setting up Claude Tag involves deciding what each channel can reach and at what level. The points below shape those decisions.

*Match connections to the channel's work.* A connection links a channel to a tool the team already uses, so that Claude can go directly from a discussion to the task it produced. A sales channel connected to the CRM lets Claude pull an account before a call. With the warehouse connected, Claude can run the query that settles a question in a data thread. A support channel can get a drafted ticket reply, and an engineering channel can get a pull request for the fix just agreed.

*Set access with the whole channel in mind.* Every member can use a team connection at the level given to Claude's account in that tool. Give that account the ability to change the issue tracker, and anyone in the channel can have Claude update a ticket. Limit it to reading, and Claude can only look tickets up. The group of possible requesters includes people without a Claude account, because by default none is needed to tag Claude in a channel and the organization covers the work.

*Decide how personal connectors are approved.* Where available to the organization, members can have Claude use connectors from their own Claude accounts. Claude first shows the requester a prompt nobody else sees, offering Allow, Allow with review (each response is approved before posting), and Don't allow (the connectors go unused for that request). On the Enterprise plan, an Owner of the Claude organization can take away either Allow or Allow with review.